A freight-rail yard is porting its shift-report service from Java to Go, and the developer has reached the lines that adjust individual abilities of the service's agent. A line-for-line translation does not work, because the two SDKs shape these entries differently.

In Claude Managed Agents the lines are `configs` entries of `agent_toolset_20260401`, each built from a per-tool type. Java passes a built object to `addConfig` (dots stand for the entry's settings):

```java
.addConfig(BetaManagedAgentsWebFetchToolConfigParams.builder()...build())
```

Go wraps a pointer to the per-tool struct in a union struct and fills the arm for that tool:

```go
BetaManagedAgentsAgentToolConfigParamsUnion{OfWebFetch: &anthropic.BetaManagedAgentsWebFetchToolConfigParams{...}}
```

The Go union has an arm for each of the eight built-in tools. Besides `OfWebFetch`, they are `OfBash`, `OfRead`, `OfWrite`, `OfEdit`, `OfGlob`, `OfGrep` and `OfWebSearch`, so a Java override for the shell tool ports to an entry using `OfBash`.